# Elicitation in the mcpdo connection client

`mcpdo` is an experimental command-line client in the `@modelcontextprotocol/inspector` package. It connects to an MCP server once and keeps the named connection open in a background daemon, `mcpdod`. Elicitation is the moment when a server asks a question in the middle of a call. It reaches `mcpdo` in three forms: a legacy `elicitation/create` request, a modern MRTR round, or a task that reaches `input_required`.

What happens next depends on where the command runs. On an interactive TTY, `mcpdo` asks the question inline. A form-mode elicitation becomes one prompt per field, followed by a review step. A URL-mode elicitation prints the URL and waits until the user confirms they have finished.

A script or agent is handled differently. With `--format json`, or with no TTY, the command returns `elicitationPending` together with an `elicitationId`, and the call stays parked on the daemon. The answer can come from any shell:

```bash
mcpdo elicitation/respond <elicitationId> approved:=true   # form fields as key:=value or JSON
mcpdo elicitation/respond <elicitationId> --done           # URL mode: I finished
mcpdo elicitation/respond <elicitationId> --decline        # form mode only
mcpdo elicitation/respond <elicitationId> --cancel         # either mode
```

The replies are not interchangeable. `--done` belongs to URL mode, `--decline` is valid only for forms, and `--cancel` fits both. `mcpdo` never accepts a URL-mode elicitation automatically.

Parking has two limits. An unanswered elicitation is cancelled after 10 minutes. Each connection holds just one parked elicitation at a time, and until that one is answered, other calls on the same connection are refused.